A marketing agency's agent checks client landing pages that live on many subdomains of a public site-building service. Tired of adding addresses one by one, the developer considers a single pattern that matches every subdomain.

Claude Managed Agents (beta) has two rules for choosing entries in `allowed_hosts`, the host list of a cloud environment with `limited` networking. The first is to list only hosts you operate or trust. The second is to avoid `*.` wildcards and shared-hosting domains where anyone can publish content. The agency's shortcut is a wildcard over a shared-hosting domain, exactly what the second rule warns against.

The risk comes from how access works: it is granted by host, an allowed host can receive uploads, and a prompt injection could use any reachable host to copy files out of the sandbox. The developer should name exact hosts the agency operates or trusts.